# Code review: tagging a Managed Agents deployment without side effects

The change under review was meant to do two things to a Claude Managed Agents deployment: record an owner in its metadata and delete an obsolete `team` key. It posts this body to the Claude API's beta endpoint `POST /v1/deployments/{deployment_id}`:

```json
{
  "agent": "agent_011CZkYpogX7uDKUyvBTophP",
  "vault_ids": [],
  "resources": [],
  "metadata": {"owner": "reports"}
}
```

**Comment 1, `agent`.** Passing the agent ID as a string re-pins the deployment to that agent's latest version. If the deployment should stay on its current version, drop the field. Selecting a particular version takes an `agent` object with both id and version specified. The agent can be preserved or changed, but never cleared.

**Comment 2, `vault_ids` and `resources`.** These empty arrays look like placeholders, yet an empty array clears the field exactly as null does. Both fields are full replacements, so this body detaches every vault and every GitHub repository, file and memory store resource. When they do need editing, send the complete list, up to 50 vault IDs and 500 resources.

**Comment 3, `metadata`.** Upserting `owner` with a string is correct. The `team` key survives, though, because metadata is patched and unmentioned keys stay. Set it to null to delete it. Keep the storage limits in mind as well: 16 keys, 64 characters per key, 512 per value.

**Comment 4, general.** Every body parameter is optional (`agent`, `async_tools`, `budget`, `description`, `environment_id`, `initial_events`, `metadata`, `name`, `resources`, `schedule`, `vault_ids`), and an omitted one keeps its value. The body can shrink to the intended change:

```json
{
  "metadata": {"owner": "reports", "team": null}
}
```